**Where a deployment's sessions get their container configuration**

Sessions created from a Managed Agents deployment (beta, Claude API) take their container configuration from an `environment`. The deployment points to that environment by ID when it is created with `POST /v1/deployments`, and the field that carries the ID is `environment_id`. A value of up to 128 characters is accepted, an empty string is not, and the field cannot be omitted from the request body.